`multiagent_20261001` is the `type` value of the `multiagent` config on a lead agent in Claude Managed Agents (beta). A lead is the coordinator that delegates to other agents within one session. The config has a `subagents` block for spawned threads and a `workflows` block for workflow runs. When both blocks are enabled, both list `predefined_agents` and both disable `inline_agents`, the lead delegates only to the listed agents. This Python SDK argument assumes two agents created earlier, `reviewer` and `test_writer`:

```python
multiagent={"type": "multiagent_20261001",
            "subagents": {"type": "enabled",
                          "predefined_agents": [reviewer.id, test_writer.id, {"type": "self"}],
                          "inline_agents": {"type": "disabled"}},
            "workflows": {"type": "enabled",
                          "predefined_agents": [reviewer.id],
                          "inline_agents": {"type": "disabled"}}}
```